**Q: My Claude Code hook blocks some answers to MCP forms, and I added `reason` and `systemMessage` so people know why. Nothing shows up. Did I put them in the wrong place?**

Placement isn't the problem. For the `ElicitationResult` event, which runs after a user responds to an MCP server's request for input, Claude Code discards `reason`, `systemMessage` and `continue` from the hook's JSON output. This holds whichever `action` you return: `accept`, `decline` or `cancel`.

Writing to stderr doesn't help either, because Claude Code doesn't show it when the hook declines, so neither the user nor the server learns the reason. The `action` in `hookSpecificOutput` still takes effect, along with `content` when you return `accept` with new values.